Why would a streamed Claude API request finish without a single character reaching the terminal? One thing to check in Ruby code is whether the final message was fetched too early. In the snippet below, `stream` comes from `client.messages.stream` in the Anthropic Ruby SDK, and the first line consumes it.

```ruby
message = stream.accumulated_message      # consumes the stream
stream.text.each { |text| print(text) }   # yields nothing
```

Swapping the two lines fixes it: `stream.text` has to run before `stream.accumulated_message`.